**Five searches, an Opus reviewer and a terminal (Python)**

Suppose a debugging agent on the Claude API should search the web at most five times, run bash commands through your application and ask `claude-opus-5-6` for a plan mid-task. The Python list below covers all three. The search and advisor entries are server-side tools identified by `type`, while the bash tool is custom and supplies its own `input_schema`. The middle entry is the advisor tool, which is in beta.

```python
tools = [
    {
        "type": "web_search_20250305",
        "name": "web_search",
        "max_uses": 5,
    },
    {
        "type": "advisor_20260301",
        "name": "advisor",
        "model": "claude-opus-5-6",
    },
    {
        "name": "run_bash",
        "description": "Run a bash command",
        "input_schema": {
            "type": "object",
            "properties": {"command": {"type": "string"}},
        },
    },
]
```